For a drone-surveying firm's report generator, bucket health has always meant one test: can something be written to it? The team wonders whether Anthropic's verdict means the same thing.

It doesn't, in either direction. Anthropic's daily check of customer-owned storage on the Claude API also fails on a changed setting, such as an added lifecycle rule. A bucket can therefore accept writes while `status.healthy` is `false`, and the fix is to look for the setting that changed.

The reverse also happens. If only the IAM roles for Transcripts and Safety Cases fail, the daily check can pass. The organization webhook events (beta) `external_storage.failed` and `external_storage.recovered` might both be missed, and `status.healthy` might not change. The team has to cover that case itself by watching for Transcripts and Safety Cases objects in the bucket.